Your own turn counter is required whenever a Ruby agent on the Claude API refuses tool calls from within the beta tool runner's `each_message` iteration. The runner's `max_iterations` limit ignores the turns that your code answers itself, even though the function is successfully prevented from running. The call that produces such a turn passes Claude's yielded content along with a `tool_result` for every call, and it is written `runner.feed_messages({ role: "assistant", content: message.content }, { role: "user", content: tool_results })`.